**Q: Fast mode in Claude Code: does it matter when I toggle it?**

It matters for turning it on. Fast mode is part of the key for the prompt cache, the stored state that makes re-sending earlier conversation cheap. If you enable it in the middle of a conversation, the cache no longer matches and the conversation has to be prefilled (processed as input) again, and that re-prefill happens at fast mode prices. For that reason, Lydia Hallie's August 14, 2026 article "Maximizing the value of your Claude Code sessions" advises turning fast mode on at the start of a session if you plan to use it. Switching it off again is free as far as the cache is concerned.